**Porting the EFS bucket config by hand. Can I skip the `safeguards-data/` entries? They look like duplicates.**

Keep them. In Enterprise Frontier Safeguards (EFS, in beta) customer-owned storage on Amazon S3, five IAM roles have permissions that also apply to the same prefixes under `safeguards-data/`: `ingest`, `read`, `maintenance`, `media-erasure` and `verify`. For instance, `ingest` writes under `slab/`, so its permission covers `safeguards-data/slab/` too. The `transcripts` and `review` roles aren't among the five.

Roles aren't the only place these prefixes matter. The bucket's lifecycle rules and its bucket policy cover the `safeguards-data/` prefixes as well. When you build with your own tooling, copy every setting from the CloudFormation template.